**Troubleshooting: my MCP server asks users to paste base64**

*Symptom.* A Model Context Protocol (MCP) server needs a file from the user, so its instructions say something like this:

```text
Provide the file as a base64 string, or give its local path.
```

Users have to handle the encoding themselves.

*Cause.* This is the pattern described in the charter of the MCP File Uploads Working Group (first dated 2026-04-23). Servers needing a user's file fall back on prose that requests base64 strings or local paths, which makes the UX inconsistent and shifts encoding details onto end users.

*Is there a standard fix yet?* There is a proposal. SEP-2356, "Declarative file inputs", anchors the group's plan for a minimal, schema-level way to declare file inputs along with a wire format for delivering them. A SEP proposes a change to the MCP specification, and this one is listed as Draft in the charter's 2026-10-21 revision. Do not treat it as accepted specification.

*What is planned for SDK users?* The reference implementations in scope are SDK types and helpers for `FileInputDescriptor`, data URI encoding, and a sample host flow showing how a picker is invoked and how the value is substituted. All of these are planned deliverables tied to the draft proposal.

*What is planned for existing servers?* The group's documentation scope includes a migration guide written for servers that rely on ad-hoc base64 instructions like the one above, together with specification sections covering file input declaration.